**Claude Tag and edited Slack messages**

Claude Tag, the Claude app in Slack, picks up `@Claude` mentions only from new messages. An edit doesn't count as a new message, so adding the mention to something you already sent triggers no response. For example, if you posted a question in a channel, forgot to tag Claude, and then edited the post to include `@Claude`, nothing happens. Send a new message that includes the mention instead.